Browser logic in a scholarship-finder written in Python is scattered through its main loop, and nobody can tell which operations are covered. A single dispatcher solves this for applications that handle calls from Claude's browser use tool (`browser_toolset_20260801`) themselves. It maps each member tool's name to one of the app's own handlers and pulls out that member's parameter:

```python
def handle_browser_action(name, tool_input):
    if name == "navigate":
        return navigate(tool_input["url"])
    elif name == "left_click":
        return click(tool_input["target"])
    elif name == "type":
        return type_text(tool_input["text"])
    raise ValueError(f"Unknown or unimplemented member: {name}")
```

The final `raise` covers every member without a handler. The loop that runs a turn's calls catches the exception, so the call is still answered:

```python
try:
    result["content"] = handle_browser_action(block.name, block.input)
except Exception as err:
    result["content"] = f"Error: {err}"
    result["is_error"] = True
    failed = True
```

With `failed` set, later calls in that turn are skipped and answered as not executed.